**Design note: structuring our Agent Skills around on-demand loading**

*Context.* We are writing several Agent Skills, each a directory with a `SKILL.md` file of YAML frontmatter and Markdown instructions. Agents load skills by progressive disclosure, meaning that they take in more detail only as a task calls for it. The order is metadata, then instructions, then resources, and the Agent Skills specification says that skills should be structured to take advantage of it.

*Decision 1: write the metadata with care.* The `name` and `description` fields, about 100 tokens, are loaded at startup for all skills. Each description will state both what the skill does and when to use it, as this one does:

```yaml
description: Extract PDF text, fill forms, merge files. Use when handling PDFs.
```

*Decision 2: one topic per reference file.* Additional documentation goes in the optional `references/` directory. Because agents load those files on demand, a smaller file means less use of context, so we keep each one focused. Finance material and legal material get their own files, `finance.md` and `legal.md`.

*Decision 3: flat references.* Splitting material into many small files could tempt us to link them in a sequence, with one file leading to a second and the second to a third. We will not do that. File references stay one level deep from `SKILL.md`, and deeply nested reference chains are to be avoided. Every file that an agent may need is named directly in `SKILL.md`.

*Rejected alternative.* A single large reference file would be simpler to link, but an agent that needed one topic would load the others with it.